A TypeScript MCP server does not count as finished until its build completes successfully, and the build should always come before running it. That condition is set by the Node/TypeScript guide in Anthropic's mcp-builder skill, which covers projects that already depend on v1 of `@modelcontextprotocol/sdk`. Auto-reload during development comes from `npm run dev`, the server is launched with `npm start`, and the command that must pass is `npm run build`.

```bash
npm run build
npm start
```